A seller with direct-to-consumer (DTC) or Amazon products may want to publish them to a TikTok Shop, hold inventory, orders and fulfillment in sync, and follow the performance of each shop. One Claude marketplace listing claims all of these abilities for its plugin, which is called AfterShip Channels for TikTok Shop.